Marco, a brand designer at a cycling retailer, saved the company's colors and fonts in Claude and passed them to three teammates. Now he wants all staff to get them automatically, but he can't do it himself even though he holds the Admin role.

What he built is a design system in Claude Artifacts, and on Team and Enterprise plans its permissions are split. Any user with access to design systems can create one, share it with specific people, and delete their own. Only an organization Owner or Primary Owner can share one with everyone in the organization, set or remove the organization default, or delete another person's design system that's shared with everyone.

Members with the User, Admin, or a custom role can't share with everyone or change the default, so Marco needs an Owner or Primary Owner for this step.